**Q: My new agent came back with no region in its model settings. Where does inference run, then?**

It follows your workspace. On a Managed Agents agent, the geographic region for model inference is held in `model.inference_geo`, an optional string in the model configuration. When that setting is unset, requests fall through to the workspace's `default_inference_geo`. An agent returned by the Claude API's Create Agent endpoint (`POST /v1/agents`, which is in beta and needs `managed-agents-2026-04-01` in the `anthropic-beta` header) can therefore be valid without the field. To find the region that applies, check `model.inference_geo` on the agent first and, if it is unset, look at the workspace's `default_inference_geo`.